Filling in a vendor spreadsheet for a greeting-card generator, a solo developer reaches a column titled "who processes what" and types "AWS" for the whole Claude row, since the app signs in and pays through an AWS account. The app uses Claude Platform on AWS, where the roles are divided between two companies.

Anthropic is the data processor for inference inputs and outputs. In this app, those are the occasion details sent to Claude and the verses that come back. AWS processes billing and identity metadata under the marketplace model. Customers who use Claude through Claude Platform on AWS are subject to Anthropic's data use terms, published at https://www.anthropic.com/legal.

The row is better split in two: Anthropic for prompts and responses, with a link to those terms, and AWS for billing and identity metadata.